Four things must be supplied before the Anthropic Terraform provider can create a deployment, a configured instance of an agent: which agent to deploy, which environment to use, which events to send first, and a human-readable label. The agent is identified by its `id`, optionally with a `version`, and it cannot be missing or archived. In `anthropic_beta_deployment`, these four required arguments are `agent`, `environment_id`, `initial_events` and `name`. The first one wraps an inner `agent` object, shown here with a sample ID:

```terraform
agent = { agent = { id = "agent_011CZkYpogX7uDKUyvBTophP" } }
```